Before a quarterly review, Kwame has to pull together a picture of his fashion brand's online business: which customer groups exist, which campaigns have been set up, and how site search is performing. All of it is in Bloomreach, and he wants to know how much of it Claude could look at for him.

Loomi Connect, a plugin in the Claude marketplace, gives Claude read access on two fronts. For Bloomreach Marketing and analytics, the readable objects are projects, customers and events, segmentations, campaigns, scenarios, reports, catalogs, and related configuration. For Bloomreach Search, Claude can read merchandising, catalogs, categories, and performance data.

Kwame's list fits within that coverage: segmentations and campaigns come from the Marketing side, and performance data comes from the Search side. He signs in with Bloomreach SSO, and what Claude can see is limited to what his existing IAM permissions already allow.